Claude Haiku 3.5 received vision support in a Claude Platform update dated February 24, 2025. Vision support is the capability that lets a model analyze images, so from that day Claude Haiku 3.5 could be given an image to examine. Anthropic added the capability on the same date that it launched Claude Sonnet 3.7.